**Question:** What are all the states an MCP proposal can be in?

**Answer:** Major changes to the Model Context Protocol (MCP) are proposed through Specification Enhancement Proposals, or SEPs, and there are eight SEP statuses: Draft, In-Review, Accepted, Final, Rejected, Withdrawn, Superseded and Dormant. Draft and In-Review describe review, informal for the first and formal by the Core Maintainers for the second. Accepted means the reference implementation is awaited, and Final means it is complete. Rejected proposals were turned down by the Core Maintainers, Withdrawn ones were pulled by the author, Superseded ones were replaced by a newer SEP, and Dormant ones had no sponsor and were closed after 6 months.